A team lead prepares a repository for new hires and puts the LLM gateway token in the `env` block of the project's `.claude/settings.json`. A newcomer tests the gateway with curl, gets a good response, starts Claude Code, and is asked to log in anyway.

Timing is the cause. In an interactive Claude Code session, an `env` block in a project's `.claude/settings.json` or `.claude/settings.local.json` takes effect only after the first-run wizard and the trust prompt. Until then the CLI has no credential of its own, and the passing curl test doesn't change that.

The token has to come from a place read before first-run setup. `ANTHROPIC_AUTH_TOKEN` works as a shell export, in the `env` block of `~/.claude/settings.json`, or in managed settings.